An engineer at a video studio exposes rendering jobs through a Model Context Protocol (MCP) server. A render can't finish while the caller waits, so he has started sketching his own scheme of job tickets. Before building further, he wonders whether the protocol already has something for work that runs in the background and has to last.

MCP's existing foundation for durable asynchronous execution is called Tasks. It comes as an extension with this identifier:

```
io.modelcontextprotocol/tasks
```

Its specification is SEP-2663: Tasks Extension (a SEP is a numbered MCP specification proposal), and its repository is `modelcontextprotocol/ext-tasks`. He should read SEP-2663 before designing a private scheme. Tasks is an extension rather than part of the core protocol: the MCP Tasks and Events Working Group lists its stabilization and promotion into core as in progress.